The Anthropic account team is part of the response whenever the **Beta token** of a Claude Enterprise research preview MCP tunnel could be exposed. Two actions fall to an Owner in that case. One is rotating the token, because a Beta token has no **Revoke**; this disconnects the tunnel clients that use it. The other is contacting the account team. The response isn't complete with rotation only.